A platform team at a music-instrument seller has two requests. Designers want the back-office assistant to gain the company's own display tools and helpers, and Sofia, who owns the staff portal, wants a page where employees can see and remove what the assistant remembers.

`MerchantAgent`, from the `merchant_agent_runtime` package in Anthropic's `commerce-agents` repository, has a place for each. A deployment's extensions are appended through `extra_presentation_tools` and `extra_delegates`, so they are added alongside what the agent already has. For memory, `agent.memory` is the agent's `MemoryRuntime`, and a portal with its own memory routes reads and deletes through `agent.memory.store`. Sofia's page would therefore call through `agent.memory.store` for both listing remembered facts and deleting them.